**Tools that Claude for legal teams connects to**

Claude for legal teams, Anthropic's offering for legal work, connects to tools that legal teams already use. The named examples are iManage, NetDocuments, Ironclad and Bloomberg Law. Anthropic presents these connections as a way to skip re-explaining context, copy-pasting material and switching between tabs, because Claude can reach the team's sources directly.